**Who can switch off the organization policy or Approvals**

Switching off the Claude Approvals organization policy isn't limited to people with an Owner role in the Claude organization. A second role can do it too, and can also turn off Claude Approvals, the check on GitHub pull requests that follows your policy file. That role is the Claude Ship admin, so it belongs next to Owners on any list of people able to remove these approval requirements.